Every few weeks another team at Kofi's company creates a new GitHub repository for Claude Code plugins, and every time he edits the approved list by hand to add it.

An owner wildcard ends that chore. In Claude Code's policy lists, a `github` source whose `repo` is `owner/*` matches every repository under exactly that GitHub owner. It works in `strictKnownMarketplaces`, the allowlist, and in `blockedMarketplaces`, the blocklist.

```json
{
  "strictKnownMarketplaces": [
    { "source": "github", "repo": "your-org/*" }
  ]
}
```

The wildcard requires Claude Code v2.1.223 or later. It is valid only in those two lists, so registering a marketplace through `claude plugin marketplace add` or `extraKnownMarketplaces` still takes one named repository. An allowlist with no `{"source": "skills-dir"}` entry, like this one, also stops skills-directory plugins from loading.